**Our booking system serves the agenda at `/events/spring-workshop/agenda`. Does the address I give my MCP resource have to mirror that path?**

No. Every MCP resource (data that an MCP server offers for people to attach to a message) needs an address, which developers call a URI, but whoever writes the MCP server chooses it. It doesn't have to match anything in the system that stores the data. You could name yours `agenda://spring-workshop` while the function behind it fetches from `/events/spring-workshop/agenda`. The one guideline on the choice comes from the MCP specification: begin the address with something other than `https://`, unless an app could fetch the data straight from the web without the MCP server.